A plumbing company's dispatch tool labels incoming job requests using Claude Haiku on the Claude API. Four Haiku names are scattered through its services, and the developer has been trying each by hand to see which ones respond.

Anthropic's model status table makes the trial and error unnecessary. Two are Active, meaning fully supported: `claude-haiku-5-5`, with tentative retirement not sooner than October 7, 2027, and `claude-haiku-4-5-20251001`, not sooner than October 15, 2026.

The other two were retired on Anthropic-operated platforms, so requests to them fail. `claude-3-5-haiku-20241022` was deprecated on December 19, 2025 and retired on February 19, 2026. `claude-3-haiku-20240307` was deprecated on February 19, 2026 and retired on April 20, 2026.

Services naming a retired model need an Active one, and `claude-haiku-5-5` has the later date. Partner-operated platforms such as Amazon Bedrock set their own schedules.